The same thinking configuration can succeed, succeed under deprecation, or fail, depending on the model named in a Claude API request. On Claude 4.5 and earlier, a developer-set budget is the sole option for thinking. Claude Mythos Preview takes such a budget too, as do Claude Opus 4.6 and Claude Sonnet 4.6, where it is deprecated. From Claude 4.7 onward the API answers with a 400 error, and adaptive thinking (`thinking: {type: "adaptive"}`) is the replacement. The field behind these differences is `budget_tokens`, which belongs to extended thinking.